**Managing where a Claude Tag Bundle is attached in Slack**

An organization that wants to see, add, inspect or remove the Slack channels and workspaces a Claude Tag Bundle is attached to has four operations for the job in the Claude platform's beta organization API:

```
GET    /v1/organizations/claude_tag/bundles/{bundle_id}/targets
POST   /v1/organizations/claude_tag/bundles/{bundle_id}/targets
GET    /v1/organizations/claude_tag/bundles/{bundle_id}/targets/{target_id}
DELETE /v1/organizations/claude_tag/bundles/{bundle_id}/targets/{target_id}
```

In order, these are List Bundle Targets, Attach Bundle, Get Bundle Target and Detach Bundle. Each attachment is called a Bundle Target, and together the four operations form the Claude Tag Bundle Targets endpoints.